Unlinking a bank in Personal Finance, Claude's beta for linked financial accounts on Pro, Max and Ultra plans in the US, stops Claude from reading your accounts at that bank. It works per bank login: every account linked with that login is unlinked together, and a single account can't be unlinked by itself. Earlier answers are not erased. What Claude already said remains in your chats, and in artifacts or shared links until you remove them. The bank can be linked again later, but unlinking your last bank permanently resets the dashboard.